The production logs of a bike-rental chatbot show an occasional warning from the Anthropic TypeScript SDK, although nobody on the team ever configured its logging. The developer wants failures to stay visible and the rest to go.

Those lines appear because the SDK starts at the `'warn'` log level, which prints warnings and errors. One step quieter is `'error'`, which prints errors alone and matches this goal:

```typescript
const client = new Anthropic({
  logLevel: "error"
});
```

There are five levels. In order of increasing output, `'off'` shows no log messages, `'error'` shows only errors, `'warn'` is the default, `'info'` adds info messages, and `'debug'` adds debug messages on top of those. The `ANTHROPIC_LOG` environment variable can set the level too. Deprecation warnings are an exception and can appear at any level, including `'off'`.